Incoming claim letters on paper need to be sorted by type and turned into action by the right team. At one fully licensed European bank, Claude does this step: it classifies each document and starts the appropriate follow-up within the teams concerned. Anthropic's customer story describes this use at N26, alongside chargeback handling and financial crime analysis.